**How far back does Opus support go for offering Enterprise Frontier Safeguards to customers? My guess was that it starts at the 5 series.**

It reaches back to Claude Opus 4.5. On the Claude API and on Claude Models on Google Cloud (Anthropic managed), seven Opus models support Enterprise Frontier Safeguards (EFS) for customer traffic: Opus 5.6, 5.5, 5, 4.8, 4.7, 4.6 and 4.5. That support is in beta and runs on the Messages API.

Check your platform before you count on it. Amazon Bedrock (bedrock-runtime) and Claude Models on Google Cloud (Google managed) list no Opus model, only Claude Fable 5.2, 5.1 and 5. EFS, for context, lets eligible customers use supported models with their safety data in a bucket that you or they hold.